Kenji runs operations for an online homeware store. His Google Sheets hold a product list with missing categories, descriptions that need translating, and a prospect list full of duplicates. Each job means repeating the same judgment on row after row.

Autosheet, a Claude marketplace plugin that runs an agent directly in Google Sheets, offers row-by-row bulk processing with AI. Its listing names five uses:

- Classifying large datasets.
- Enriching and categorizing product catalogs for e-commerce and merchandising.
- Generating, rewriting and translating content at scale for SEO and localization.
- Enriching and scoring leads for sales outbound through bulk web search.
- Cleaning, standardizing and deduplicating messy data.

Kenji's product list fits the second use, his descriptions the third, and his duplicated prospects the fifth. For each one he gives Claude a plain-language prompt and the sheet's URL or ID.